# Worked example: reading a Claude Code status line payload

Claude Code pipes JSON to the status line script, whose printed output becomes the bar at the bottom of the interface. Here is an excerpt of one payload:

```json
{
  "session_id": "abc123...",
  "transcript_path": "/path/to/transcript.jsonl",
  "model": { "id": "claude-opus-5-5", "display_name": "Opus" },
  "version": "2.1.90",
  "output_style": { "name": "default" },
  "cost": {
    "total_duration_ms": 45000,
    "total_api_duration_ms": 2300,
    "total_lines_added": 156,
    "total_lines_removed": 23
  },
  "context_window": {
    "total_input_tokens": 15500,
    "total_output_tokens": 1200,
    "current_usage": {
      "input_tokens": 8500,
      "output_tokens": 1200,
      "cache_creation_input_tokens": 5000,
      "cache_read_input_tokens": 2000
    }
  },
  "fast_mode": false
}
```

The model is `claude-opus-5-5`, displayed as "Opus", on Claude Code 2.1.90 with the `default` output style. `session_id` uniquely identifies the session, and `transcript_path` locates its transcript file.

The session has run for 45 seconds of wall-clock time, of which 2.3 seconds went to waiting for API responses. The 45 seconds accumulate across resumes and exclude any time the session wasn't running. The code gained 156 lines and lost 23.

The token totals describe what is in the context window now, taken from the most recent API response. Input includes cache reads and writes, and the last call's counts in `current_usage` show this: 8,500 + 5,000 + 2,000 = 15,500.

Fast mode is off. Other mode fields in the payload format are `thinking.enabled` for extended thinking, `vim.mode` (`NORMAL`, `INSERT`, `VISUAL` or `VISUAL LINE`) when vim mode is enabled, and `agent.name` when the session runs with `--agent` or configured agent settings.